# Catalog entry or ad-hoc target: which mcpdo auth flags apply

`mcpdo connect`, in the experimental MCP Inspector connection client, accepts either a catalog entry (a named server from a configuration file) or an ad-hoc target such as a URL. Three authorization flags behave differently depending on that choice and on the transport.

| Flag | Catalog entry | Ad-hoc target |
| - | - | - |
| `--dpop` | Works; `oauth.dpop: true` already does the same | The only way to enable DPoP |
| `--ema` | Overrides `oauth.enterpriseManaged` for that connect | Not usable |
| `--relogin` / `-r` | HTTP/SSE only | HTTP/SSE only |

**`--dpop`** sender-constrains the server's tokens with DPoP (RFC 9449) for the connection being opened. An ad-hoc target has no entry in which to set `oauth.dpop`, so the flag is required there. DPoP also applies under enterprise-managed authorization.

**`--ema`** treats the entry as enterprise-managed. Enterprise-managed authorization (EMA) lets a user sign in to the identity provider once with `mcpdo auth/ema-login` and then connect to EMA servers silently; `auth/ema-status` and `auth/ema-logout` round out the set. The flag depends on the entry's OAuth client ID and secret, which is why an ad-hoc target cannot use it. A server that needs `--ema` has to be placed in the catalog.

**`--relogin`** discards the server's stored tokens before connecting, so a server that requires auth gets a fresh sign-in. The counterpart at the other end of a session is `mcpdo disconnect <name> --clear-auth` (`-c`), which closes the connection and clears its tokens for the next `connect`.

```bash
mcpdo auth/ema-login
mcpdo connect my-server --ema --dpop
```